**What's the least code my TypeScript backend needs to pass Claude's streaming answer through to the web page?**

One line after you create the stream. The Claude TypeScript SDK (`@anthropic-ai/sdk`) can relay a stream itself, so you return its readable form as the response body and skip designing a wire format:

```typescript
const stream = client.messages.stream({
  model: "claude-opus-5-6",
  max_tokens: 64000,
  messages: [{ role: "user", content: "Write a story" }],
});

return new Response(stream.toReadableStream());
```

On the page, `MessageStream.fromReadableStream(res.body!)` picks the stream up again. Be aware that `toReadableStream()` filters nothing: every event travels to the browser, including thinking and tool calls. When users shouldn't see those, send only the text from the server instead of relaying the whole stream.